# Three failed refreshes compared by what they cost

A developer reviews three failures from a Linked billing app, where each customer's OAuth tokens are renewed at `auth.claude.com` under the Claude Platform OAuth beta. The deciding question each time is whether the refresh token reached the server and was used.

**First failure: the token is still usable.** A code change added a `scope` parameter to the refresh request, which returned `invalid_scope`. The same error appears when `billing:attribution` is no longer on the app. Nothing was revoked, so the developer removed the parameter and sent the same token again. An `invalid_client` response (a failed client assertion) or an `invalid_request` response would have been just as recoverable. So would a connect timeout, where the token was never sent, and a `429` or a `503` refusal, which call for a wait. A refusal has a `retry-after` header and `"type": "error"` at the top level of the body.

**Second failure: one customer must link again.** A refresh got `invalid_grant`. After ruling out a suspended organization and a cause affecting every customer, the developer found that the refresh token had expired. A new link is the remedy, as it is when the token was already used, the connection ended or its workspace was archived.

**Third failure: other customers are at risk.** A refresh timed out while waiting for the answer, so the app stopped refreshing that customer. A timeout, `5xx` or lost network connection can signal a fault at `auth.claude.com`. The developer paused everyone else and tried one customer, who got `invalid_grant`. That result calls for trying another customer. The next one returned new tokens, so the paused refreshes resumed. Any other outcome would have kept them paused.